After watching an agent improve each time a switch was flipped, a platform architect wants to know what each switch changed underneath. She has started opening files at random and is not getting far.

In the Claude Agent SDK workshop (anthropics/agent-sdk-workshop, built on the Python SDK), the place to look is the `build_options()` function in `01-guided-demo/agent.py`. It is the teaching centerpiece of the workshop. The function is divided into blocks, and each block shows exactly which `ClaudeAgentOptions` field gets populated when a capability is enabled.

She should read it from top to bottom. The explicit goal is that an attendee who does so walks away knowing the full API surface, and the rest of the repository supports getting people to that point. The function is written for reading, with minimal abstraction, inline toggles and comments throughout.